**We run a SaaS product built on Claude through Google Cloud, and we'd like to pass Enterprise Frontier Safeguards along to the businesses that use us. Can I just follow the normal Agent Platform instructions?**

No, your case has its own path. The standard instructions for Enterprise Frontier Safeguards (EFS) on Google Cloud's Agent Platform are not the ones to follow when the goal is to offer EFS to your own customers. Anthropic publishes separate Google Cloud setup steps for platforms, and a company in your position uses those in place of the standard Agent Platform setup. EFS, which keeps encrypted copies of covered prompts and responses in Cloud Storage buckets, is in beta.